Nine edits to security sign-offs by one librarian's account reached a library consortium's log system on Tuesday morning. A tenth, made in the same hour, arrived that afternoon. The alarm was set at ten, yet it never rang, because each run counted only newly arrived records.

Compliance API Activity Feed activities can arrive late, so the Security posture burst rule separates alerting from counting:

```sql
type == "org_security_control_attestation_updated"
AND actor.type == "user_actor"
| group by organization_uuid, actor.user_id over a sliding 1 hour of created_at
| where count(distinct id) >= 10
```

Count over every activity stored in the security information and event management (SIEM) system, so that the late tenth joins the earlier nine. Alert only for a group that holds an activity stored since the rule's last run. The window uses `created_at`, which measures the person's pace and not your ingestion's. Ten and one hour are example values.